**`stop_reason` handling with the advisor tool (Python)**

`stop_reason` steers an agent loop built on Claude's beta advisor tool. A value of `pause_turn` means a server tool is pending, so the loop re-sends the request and the API completes it. On `tool_use`, the loop runs client tools and appends their results. Anything else, `end_turn` or `max_tokens` for instance, exits. The example stops after `MAX_TURNS = 10` iterations regardless.

```python
MAX_TURNS = 10
for turn in range(1, MAX_TURNS + 1):
    response = client.beta.messages.create(
        model="claude-haiku-5-5",
        max_tokens=4096,
        betas=["advisor-tool-2026-03-01"],
        tools=tools,
        messages=messages,
    )
    messages.append({"role": "assistant", "content": response.content})
    if response.stop_reason == "pause_turn":
        continue
    if response.stop_reason != "tool_use":
        break
    results = run_your_tools(response.content)  # your tool dispatch
    if results:
        messages.append({"role": "user", "content": results})
```